An event planner wants Claude to save her method for writing post-event recaps so she can stop correcting them. Her first attempt was one vague line, "make a thing for my recaps," and she isn't sure what else Claude needs from her.

She is asking Claude to create a Claude Skill, a packaged procedure that Claude applies on its own when the task matches. Her description does most of the work, and three moves carry it. First, name the format, such as the sections a recap should have and how long each runs. Second, set the tone by saying who reads the recap and how it should sound. Third, paste one good example, a real recap she was pleased with.

Claude then structures this into a skill file. Skills need Code execution and file creation turned on, and they are available on Free, Pro, Max, Ultra, Team and Enterprise plans.